# A conversation about rewriting an orchestration prototype

Two engineers have been running Anthropic's Python orchestration mode example on the Claude API, where `claude-opus-5-6` fans substantive tasks out to parallel subagents through a Workflow tool. They now want it for real workloads.

**Priya:** Do we throw the file away and start over?

**Tomas:** No. Four patterns move across as they are. The mode reminders are the mid-conversation system messages that announce, refresh and end the mode. Standing consent is the wording in the Workflow tool's description that lets the model run a workflow without asking first. Journaling records subagent work, and the verification wave is the second round of agents that tries to refute the first round's results. Only the execution substrate around them gets sturdier.

**Priya:** Journaling stays, but surely the JSON file goes?

**Tomas:** Typically, yes. The local file gives way to a durable store. It has to outlive process restarts and remain safe when several machines write to it concurrently.

**Priya:** I also want a step that repeats until a condition is met.

**Tomas:** The example can't express that, since it's small on purpose and accepts just a flat list of subtask strings. The usual upgrade is sandboxed orchestration scripts. The model writes a short program with branching, loops and reduce steps, and we execute it in an isolated interpreter.

**Priya:** What keeps a plan from launching agents without end? We have `MAX_TOTAL_SUBTASKS`.

**Tomas:** That constant bounds a single Workflow call. We'd count subagents over the whole session and refuse to exceed a hard cap, so a runaway plan can't exhaust our quota.

**Priya:** And the bash tool is still unsandboxed today.

**Tomas:** Right, so sandboxing comes before any use beyond local experiments.